Before each release of his Electron note-taking app, Kwame walks through the signup screens by hand. He has meant to set up automated browser tests for months and never found the time.

He can hand the check to computer use in the Claude Code CLI, the feature that lets Claude see the screen and click and type in apps on macOS 14 or later. With the built-in `computer-use` server enabled in an interactive session, he points Claude at the local app and asks:

```text
test the onboarding flow
```

Claude opens the Electron app, clicks through signup and takes a screenshot at every step. This end-to-end UI test needs neither a Playwright config nor a test harness. Kwame is asked to approve the app the first time Claude needs it in the session. Pro, Max and Ultra plans include the feature, and Team and Enterprise have it in public beta.